Anthropic's alternative advisor system prompt for Claude Haiku 4.5 was measured on an internal coding benchmark, where a close variant raised pass rates by roughly 7.5 percentage points over the built-in default of the beta advisor tool. That tool lets Haiku consult a stronger model mid-task. The measured text differs from the published one: the prompt's Hard rule, which demands a consult before the first state-changing action, gained its read-only carve-out after measurement.